**Q: Claude API: how do I add an external key config, and who owns it?**

Send a POST request to the External Keys collection path, which belongs to the Claude API's beta organization endpoints:

```
POST /v1/organizations/external_keys
```

This is the Create External Key operation, and the config that it creates is owned by the caller's organization. The path has no ID segment. Take care to leave one off, since a POST to `/v1/organizations/external_keys/{external_key_id}` is a different operation, Update External Key, which partially updates a config that already exists.